Keeping the choice with the operator is the stated reason behind how the merchant agent in Anthropic's commerce-agents repository should handle an ask beyond a pricing cap. Two shortcuts would remove that choice: staging the over-cap number to test whether it gets through, and substituting the capped number when nobody asked for it. Claude is instead told to say which cap applies, offer an allowed figure as text or a chip, and hold off on staging until the operator selects it. The rule is in the pricing-promotions skill.